Ngozi works in accounts receivable and looks after the paperwork from buyers who say they are exempt from tax. Some have sent their documents, some still have to be asked, and a few old documents should be put away. She would like Claude's help with this, and her company keeps these records in Anrok.

Anrok's plugin in the Claude marketplace reads exemption certificates and can upload a certificate. Five of its tools concern certificates: `create_certificate`, `create_certificate_request`, `get_certificate`, `list_certificates` and `archive_certificate`.

Two of them begin with "create" and are easy to confuse. `create_certificate` is named for the certificate itself, while `create_certificate_request` is named for a request for one, which matches Ngozi's buyers who haven't sent anything yet. For checking what is on file she has `list_certificates` and `get_certificate`, and the tool that archives a certificate is `archive_certificate`.